Judging an AI-built interface can be split into four questions. Would the intended user recognize its language and patterns? Does the most important information appear first? Does it pass color contrast, screen reader and keyboard navigation checks? Does it acknowledge actions and explain what to do after a failure? In order, these correspond to Clarity & Mental Model, Information Hierarchy, Accessibility, and Feedback & Error Handling, the four criteria in the Claude Academy lesson "Discernment for user experience".